**Guarding `CLAUDE.md`, `.mcp.json` and similar files**

A team that cares about edits to `CLAUDE.md`, `AGENTS.md`, `.mcp.json`, the `.github` folder, or most of the `.claude` folder has to name them in a Claude Approvals rule, for example:

```yaml
  - purpose: "Agent configuration takes two people."
    paths: ["CLAUDE.md", "AGENTS.md", ".mcp.json"]
    verdict: { claude: comments, seats: 2 }
```

Relying on automatic protection is unsafe for them. Approvals gives that treatment to its built-in list of review-controlling files, which it calls protected files.